I do most of my work inside a coding agent. Is there a plugin for Claude that handles security risks without making me switch to another tool?

AWS Continuum is one option. It is a plugin listed on the Claude marketplace at claude.com/marketplace/plugins/aws-continuum, and it is built to be used directly from your coding agent. Its listing describes four things you can do with it: discover security risks, prioritize them, validate them, and remediate them. The listing says these steps apply to security risks across the software development lifecycle.